Sana's shopping assistant runs on the Claude Messages API with two client tools in `tools[]`, named `catalog_lookup` and `review_feed`. Both return links, but she wants the model to open only the product pages that the catalog returns.

On the `web_fetch_20250910` tool, `url_sources.client_tool_results` sets which client tools' results contribute fetchable URLs. It takes `{"type": "all"}`, `{"type": "none"}`, or an `only` or `except` list of client tool names from `tools[]`. An `only` list fits her case:

```json
{
  "type": "web_fetch_20250910",
  "name": "web_fetch",
  "url_sources": {
    "client_tool_results": {
      "type": "only",
      "tools": [{"type": "tool_reference", "name": "catalog_lookup"}]
    }
  }
}
```

With this entry, results from `review_feed` add no fetchable URLs. The setting covers client tools' results; server tools' results and user messages have their own keys, `server_tool_results` and `user_input`.